**When I validate my plugin marketplace repo, which version of the code gets checked, and can I point it at a specific commit?**

You control that with the optional `ref` body parameter of Validate Plugin Marketplace Repository (`POST /v1/organizations/plugin_marketplaces/validate_repository`, in the Plugins API for Claude Enterprise organizations). Pass a branch name to validate the tip of that branch, or pass a commit's full 40-character SHA to validate that commit:

```json
{
  "repository_url": "https://github.com/example-org/example-marketplace",
  "ref": "9fceb02d0ae598e95dc970b74767f19372d61af8"
}
```

Leave `ref` out and the endpoint uses the branch that a synchronization into claude.ai would read, which is usually the repository's default branch. When that branch is not the default one, the `ref` field in the returned report tells you which branch was read.